**The order of work in Aqua**

The Aqua plugin for Claude (AI-powered Quality & Unified Application Engineering) arranges project work as a sequence. According to its marketplace listing, it opens with either adaptation of existing code or stack research. Deployment setup and cold start come next, followed by toolkit and agents. The sequence ends in a feature loop, the part where features get built, and that loop is built on three things: GitHub Spec Kit, Ponytail and security skills.